**I restarted my self-hosted Claude Managed Agents server and all its data disappeared. I thought it saved things by default?**

The default storage is `memory`, and a restart erases it. Where the server keeps data is chosen by `store.backend` (`CMA_STORE__BACKEND`), whose other value is `postgres`:

```yaml
store:
  backend: postgres
```

Choosing `postgres` makes the PostgreSQL connection string mandatory. That setting is `store.database_url`, with the variable `CMA_STORE__DATABASE_URL`, and it has no default.

The remaining database settings take effect only with `store.backend: postgres`. This covers the connection strings, the pool size (`store.pool_max_conns`), event polling (`store.event_poll_interval`), and credential encryption (`store.credentials_encryption_key` and its related settings).